nCino Mortgage Admin MCP is a plugin listed in the Claude marketplace on claude.com. Its stated job is managing nCino Mortgage users and org structure directly from Claude, and the listing sums this up with the tagline "Manage nCino Mortgage users with Claude". The plugin is aimed at administrators. MCP in its name refers to the Model Context Protocol, the open protocol on which the listing says the plugin is built.